While tidying a deployment repository, an engineer at a ski resort operator finds a Helm chart called `mcp-tunnel` behind the claude.ai connectors that staff use for lift schedules. She plans to raise its version number and move on.

`mcp-tunnel` is the name of chart 2, the Helm chart from the research preview of MCP tunnels. The same string is also the default install name, so she confirms her starting point on the tunnel's page in **Organization settings > Tunnels**. The banner "This is a beta tunnel" means chart 2 or earlier, or the research preview's Docker Compose file.

Claude Enterprise can't upgrade that tunnel in place. She sets up a new one beside it under the name `mcp-tunnel-3`, with its files in their own directory. She never changes the old install's chart, because with Argo CD or `helm template` nothing stops chart 3 from replacing it.